Descriptive names are a recommended practice for skills that an owner provisions (makes available to everyone) in a Claude Team or Enterprise organization. Each skill should carry a clear name that helps users understand its purpose at a glance. When an owner chooses "Create a skill" in Organization settings > Plugins & skills, the name is entered in the modal together with the description, and that is the moment to pick wording that states what the skill is for.